A plant controller at a packaging company is counting how many order lines went out and how many were billed this month. The data from the company's Infor M3 ERP system shows only two-digit numbers, and some lines were removed by the sales desk. He needs to know what each number means and whether the removed lines belong in the total.

The Claude for Manufacturing plugin's ERP connector file gives its skills these M3 status codes:

| Record type | Code | Meaning |
|---|---|---|
| Order line | `66` | delivered |
| Order line | `77` | invoiced |
| Order line | `90` | deleted |
| Purchase order | `75` | put away |
| Purchase order | `85` | invoiced |

Invoiced has a different code on each record type: `77` on order lines and `85` on purchase orders. Deleted records, coded `90`, are excluded from every count, so the removed lines stay out of the controller's totals.